**Q: We switched our Claude Managed Agents environment from `limited` to `unrestricted` networking for one job. Did that change where `web_search` and `web_fetch` can go?**

It did, if those tools are enabled. The environment is the sandbox config in Claude Managed Agents, and its `networking` setting restricts the two web tools in exactly one mode: `limited`. There, `web_search` and `web_fetch` reach only the hosts listed in `allowed_hosts`, and with no hosts listed they return no page or search result.

Under any other networking choice, `unrestricted` included, the environment places no restriction on the web tools. Environments are also shared across agents, so consider who else uses this one. Go back to `limited` when you can list the hosts in advance, and reserve `unrestricted` for agents that must reach hosts you can't list ahead of time.